The `strict` field on a Claude API tool definition, when set to `true`, enables strict tool use, which makes Claude's tool inputs follow the tool's JSON Schema. The feature is HIPAA eligible, so it can be part of a HIPAA workload. That eligibility carries a condition: protected health information (PHI) must not be included anywhere in the tool schema definitions. The API caches compiled schemas apart from message content, and those cached schemas lack the PHI protections that prompts and responses have.